Claude API version `2026-10-21` arrives for Go applications with the SDK module whose path ends in `/v2`, written in full as `github.com/anthropics/anthropic-sdk-go/v2`. No earlier release of the Anthropic Go SDK uses that API version, since the first one to do so is version 2.0.0. Fetch the module with `go get`:

```bash
go get github.com/anthropics/anthropic-sdk-go/v2
```